A software architect designing an automated checker fears it will flood colleagues with wrong remarks, and he wants a design that filters them out. Graphite's AI code reviewer, built on Claude and described in Anthropic's case study, handles this in two ways. First, the architecture breaks complex code analysis into discrete steps, so Claude works on one specific task at a time. Second, the system runs multiple validation layers: voting, chain of reasoning, and self-critique. Their purpose is to make sure only high-quality comments reach developers. For the architect, the pattern to borrow is to split the analysis into smaller steps and then check candidate comments several ways before any of them is shown.